**Meeting minutes: scheduling the next release of the `expense-helper` plugin**

*Context.* `expense-helper` is an organization-owned plugin in our Claude Enterprise organization. Content scanning is on, and `served_version_pinned` is `false`, its default.

**1. Versions.** Dana recapped the model. A version can never be edited, so each upload adds a new one, whether the upload comes from the Plugins API, claude.ai or a Git synchronization. `latest_version_id` names the newest version, and `served_version_id` names the one that members get. On an unpinned plugin the served version normally follows the newest.

**2. Uploading through the API.** Ravi proposed `POST /v1/organizations/plugins/{plugin_id}/versions` on Friday morning. Dana noted that a version uploaded this way to an unpinned plugin is normally served at once. Members can then be left without the plugin while the scan runs, and also after a scan that fails. Friday is month-end filing, so the group rejected that slot.

**3. Saving in claude.ai.** Lena asked whether this route avoids the gap. It might: the version can wait for its scan, in which case it is stored, members keep the current version and the two pointers differ. If it does not wait, it is served at once with the same risk. Versions stored by a Git synchronization follow this rule too. For completeness, Dana added that such versions can wait on member-owned plugins, and that one saved in claude.ai can wait on a pinned plugin.

**4. Publishing.** When a member or an administrator publishes a version into the plugin, it is served and pinned as the publish goes through. A pinned plugin cannot be unpinned, and the group wants to discuss that separately.

*Decision.* Ravi uploads through the API on Monday evening.